**`client.beta.organization.complianceSettings` (Anthropic TypeScript SDK, beta)**

`client.beta.organization.complianceSettings` is the beta resource of the Anthropic TypeScript SDK for an organization's compliance settings. Its `retrieve` method reads the settings with GET `/v1/organizations/compliance_settings`, and its `update` method changes them with POST `/v1/organizations/compliance_settings`. Neither method has an ID argument; each takes only a parameters object. The return type of both is `BetaComplianceSettings`.

```ts
client.beta.organization.complianceSettings.retrieve({ ...params }) // GET
client.beta.organization.complianceSettings.update({ ...params })   // POST
```